`proxy_http_version 1.1` and two `proxy_set_header` lines are the directives that the Zoom plugin's RTMS quickstart (Anthropic's knowledge-work-plugins repository) places in the nginx block proxying the WebSocket connection of a Zoom Realtime Media Streams (RTMS) app. The first sets the proxied connection to HTTP/1.1. The other two pass the upgrade headers: `Upgrade` takes the value of `$http_upgrade`, and `Connection` is set to `"upgrade"`.

```nginx
proxy_http_version 1.1;
proxy_set_header Upgrade $http_upgrade;
proxy_set_header Connection "upgrade";
```